**A Monday chart of last week's signups in Slack**

Suppose a marketing team wants a chart each Monday morning that shows signups by campaign, the change from the previous week, and two lines about anything unusual. One message in the team's Slack channel schedules that report with Claude Tag:

```text
@Claude every Monday at 9am Eastern, post last week's campaign metrics as a chart: signups by campaign, week-over-week change, and a two-line note on anything unusual.
```

The word "Eastern" is there because Claude Tag schedules run in UTC. Running the report also requires the channel to be connected to a data warehouse, with Snowflake and BigQuery as examples.